Hannah Glaser, Applied AI Applications Manager at Carta Healthcare, says an AI system for clinical abstraction must understand what a trained clinical abstractor understands: "how to read clinical language in context, weigh conflicting evidence across documents, apply temporal logic relative to specific procedure dates, and handle ambiguity." Abstractors are the trained staff who turn patient records into registry-ready data. Anthropic's April 8, 2026 article, which quotes Glaser, notes that three abstractors can review the same cardiac case and reach different but defensible answers when physician notes point one way and imaging studies another.